**Q: `Read` deny rule or `CLAUDE_CODE_DISABLE_FILE_MENTIONS`: which keeps `@` references in Claude Code from bypassing my hooks?**

Both address the fact that `PreToolUse` hooks don't run on `@` inclusion, but their scope differs.

A `Read` deny rule targets specific paths. Claude Code doesn't include any file that the rule matches.

`CLAUDE_CODE_DISABLE_FILE_MENTIONS=1` is broader: `@` file and directory references in your messages stop including content, even for paths your hooks don't check. Claude must then open a referenced path with a tool such as `Read`, and your matching `PreToolUse` hooks run first. The variable needs Claude Code v2.1.299 or later and belongs in your shell or the `env` block of user or managed settings; project and local settings ignore it.